An admin panel in a PHP product-description writer lets staff enter raw overrides for Claude requests. The developer building it wonders whether to label the length field `maxTokens`, as in the method call, and whether a partial override blends with the original value.

The Anthropic PHP SDK's extra request options (`extraBodyParams`, `extraQueryParams`, `extraHeaders`) expect keys as the API spells them. The body key is `max_tokens`, while `maxTokens` is only the SDK's named parameter.

```php
use Anthropic\RequestOptions;

$message = $client->messages->create(
    maxTokens: 1024,
    messages: [['role' => 'user', 'content' => 'Describe a wool scarf']],
    model: 'claude-opus-5-6',
    requestOptions: RequestOptions::with(
        extraBodyParams: ['max_tokens' => 300],
    ),
);
```

This request goes out with 300. An `extraBodyParams` key matching a documented parameter replaces that parameter entirely, nested values included. Nothing is merged, so an override of a nested parameter must contain the full value.